**Q: An old script of ours used to read organization settings from the Compliance API and now gets 403. Its key only has `read:compliance_org_settings`. Isn't that exactly the right scope?**

It was the required scope before June 30, 2026, but it has since been retired. The effective organization settings endpoint (`GET /v1/compliance/organizations/{org_uuid}/settings`) now requires `read:compliance_org_data`, and a key carrying only `read:compliance_org_settings` receives 403 Forbidden. The retired scope also can't be selected or granted when you create a key.

Create a new Compliance Access Key with `read:compliance_org_data` and point the script at it. The old key will still be listed in the endpoint's `api_keys` array for audit and cleanup visibility, even though its scope no longer grants access.